**The Atlan Plugin for Claude Code**

Atlan is a data catalog plugin for Claude Code, listed in the Claude plugin marketplace. A data catalog is an inventory of an organization's data assets, such as its tables. The plugin links Claude Code to the user's own Atlan catalog, and the user can then search, explore, govern and manage those assets by writing requests in natural language.

The Atlan MCP server powers the plugin. Authentication follows OAuth 2.1, which the marketplace listing describes as secure, and the user needs no API keys to connect.

Catalog operations reach Claude Code as MCP tools, and the plugin provides 15 of them. Twelve are enabled by default. The other three become available only through feature flags, so a default installation does not expose the full set.

Three of the plugin's core capabilities deal with finding assets, understanding them and keeping their descriptions current:

- **Semantic search** looks across the data catalog by meaning, so a user can ask for assets related to a topic.
- **Lineage traversal** follows the connections between assets in both directions. Upstream lineage shows where an asset's data comes from, and downstream lineage shows what depends on that asset.
- **Asset metadata updates** change the information that the catalog holds about an asset.

Search and lineage traversal read from the catalog, while metadata updates write to it. The plugin is therefore a tool for changing an Atlan catalog as well as for browsing it.